A hobbyist is building a Windows trivia-night app. Players type messages to one another, and the app also needs to receive commands from other participants, such as a signal to show the next question. She asks which events carry each kind of traffic.

The Zoom Video SDK separates them in `IZoomVideoSDKDelegate`, the class that receives its events, according to the Windows reference in the Zoom plugin for Claude (anthropics/knowledge-work-plugins). Chat has three callbacks: `onChatNewMessageNotify` for a new message, `onChatMsgDeleteNotification` for a deleted message, and `onChatPrivilegeChanged` for a change in chat privilege. Commands use the command channel, which has two callbacks of its own:

```cpp
void onCommandReceived(IZoomVideoSDKUser* sender, const zchar_t* strCmd) override {
    // Called when command received
}
void onCommandChannelConnectResult(bool isSuccess) override {
    // Called when command channel connection result
}
```

Her question signals arrive in `strCmd`, and `isSuccess` tells her whether the channel connected.